**On claude.ai, Claude made me a spreadsheet without my configuring anything. Why does my own Skill need extra steps?**

The two kinds of Agent Skills have different entry requirements on claude.ai. Pre-built Skills, Anthropic's own set for PowerPoint, Excel, Word and PDF, are active when you create documents, and Claude uses them with no setup.

A custom Skill, meaning one that you wrote, needs three things:

1. You upload it as a zip file.
2. Your plan is Pro, Max, Ultra, Team or Enterprise.
3. Code execution is enabled.

Once a custom Skill is available, it works the same way as a pre-built one: Claude uses it automatically when it is relevant to what you ask.